**How to turn on Enterprise Frontier Safeguards for a workspace**

These steps enable Enterprise Frontier Safeguards (EFS, in beta) on Claude Platform, for an Organization Admin whose organization already has access.

1. Confirm that the workspace is a valid candidate. The Default Workspace can't take EFS, and a workspace that handles protected health information (PHI) must not be moved to it.
2. Open the Data retention page in the Claude Console. At the top, switch from **Organization** to the workspace.
3. Select the **Enterprise Frontier Safeguards** card before anything else. An **Ineligible** badge on the card has a tooltip that gives the reason and the action to take.
4. Select your storage.
5. Select your own encryption key, if you want one.
6. If a checkbox about PHI appears, read it; it is required. It is shown when the organization has both a Legacy Zero Data Retention (ZDR) arrangement and a Business Associate Agreement (BAA) with Anthropic, and it returns every time EFS is turned on for a workspace.
7. Save.

For a workspace that doesn't exist yet, go to the Workspaces page at platform.claude.com/settings/workspaces and pick the EFS card, the storage and the optional key while creating it.

Saving has a side effect: the Claude Console switches Anthropic Human Review off for the workspace, since it is always off under EFS. From then on, your organization must review any Safety Cases that Anthropic sends, so name the people on your team who will do that review.